Viktor restricted SSH hosts by deploying `sshHostAllowlist` in Claude Code's managed settings on his company's laptops. Then he notices a consultant on one of them running a Claude Desktop session on an unlisted server. The consultant had switched the app to a client organization's admin console configuration.

Until a Claude Desktop managed profile governs the device's configuration, the user chooses which configuration the app uses. A list from another organization's admin console, or from a bootstrap server that Viktor's organization doesn't run, can then take priority over the list in Claude Code's managed settings.

To control which configuration applies, he deploys a machine-scoped Claude Desktop profile with `forceLoginOrgUUID` set to his Claude organization's ID. His inference provider keys or bootstrap keys go in the same profile, or he configures the provider in the admin console. The app then stops reading the configuration that users applied.